**My parser treats null and `[]` the same for Cowork's telemetry capture setting. Any problem with that?**

Yes, they mean different things. `cowork_otlp_content_capture`, returned by the Compliance API's `GET /v1/compliance/organizations/{organization_id}/settings`, lists the kinds of content Cowork's OpenTelemetry export may include. The kinds are `assistantResponses`, `rawApiBodies`, `toolContent`, `toolDetails` and `userPrompts`.

An empty list means none of them may be included. Null means the organization hasn't saved a list at all, so each device's own configuration decides, and Cowork's default applies on a device that has none. Reading null as "nothing captured" would be a mistake.

One pairing to expect: whenever `userPrompts` is in the list, `assistantResponses` is listed as well.